Suppose a developer creates a Claude Managed Agents (beta) cloud environment with `limited` networking, asks for pandas in `packages`, puts `pypi.org` and `files.pythonhosted.org` in `allowed_hosts`, and still receives a 400 error. Naming registry hosts by hand does not satisfy the API when preinstalled packages are requested. The request is accepted on this point only when the `networking` object, shown here in Python, turns on `allow_package_managers`:

```python
"networking": {"type": "limited", "allow_package_managers": True}
```